The internal dashboard at a language-flashcard app shows a red "Expired" badge beside any security sign-off that ended without a person touching it. A colleague keeps checking the calendar and finds that the end dates are still months away.

The badge misreads Claude Platform's Security posture data. A sign-off there is an attestation on a security control, and the Compliance API Activity Feed records changes to it as `org_security_control_attestation_updated` activities. When `action == "lapsed"`, the attestation ended automatically because the control's check result, or its current value, differs from the one the attestation was saved on. The value does not signal that the end date, `review_date`, went by.

A more accurate badge reads "Control changed since sign-off", and it sends the reader to review the control that the activity names. The `lapsed` activity can come late.